**What to leave alone when one-value enums disappear in PHP and Ruby**

If you build Claude API requests from plain Ruby hashes or PHP arrays instead of SDK classes, the removal of single-member enums in the move to version `2026-10-21` asks for no edits there. Do not strip the type key from them: PHP arrays go on needing `'type'`, and Ruby hashes go on needing `type`. A user message sent to a beta Managed Agents session in Ruby names its event type and its content block type:

```ruby
client.beta.sessions.events.send_(
  session.id,
  events: [{type: "user.message", content: [{type: "text", text: "Hello Claude!"}]}]
)
```